**`name` in a peer origin (TypeScript Agent SDK)**

`name` is the sender's display name in a `peer` origin, the TypeScript Agent SDK's provenance record for a message from another Claude Code agent. Claude Code normalizes it before you see it. First it strips Unicode control, format, surrogate, and line or paragraph separator code points. Then it trims the result and caps it at 64 code points with an ellipsis. The field is optional and requires Claude Code v2.1.205 or later.

```typescript
{ kind: "peer"; from: string; name?: string } // excerpt of SDKMessageOrigin
```